**`client.messages.create` in the Opus synthesis step**

`client.messages.create` is the Anthropic Python SDK method that performs the final synthesis in Step 6 of the Claude Cookbook recipe "Using Haiku as a sub-agent" (published March 13, 2024). The call sets `model` to `"claude-opus-5-5"`, which selects Claude Opus 5.5, and `max_tokens` to 4096. Its `messages` argument carries the user's question and the information that the Claude Haiku 5.5 sub-agents extracted from the PDFs.

```python
from anthropic import Anthropic

client = Anthropic()
response = client.messages.create(model="claude-opus-5-5", max_tokens=4096, messages=messages)
```